# Worked example: a labeled report and a screenshot of its first page

A Claude Enterprise organization uses Inference hooks with **Check files** on and **Send file content** off. Its AI security server denies files by Microsoft Purview sensitivity label (MIP label) and passes transcripts to a data loss prevention (DLP) scanner. File checks are in beta.

**Upload 1: the labeled report on claude.ai.** Assume a file check covers this upload. A `file` event fires before the file is stored, and its frame holds the metadata and sensitivity labels. That is enough for a verdict: a label check works without turning on **Send file content**.

**Upload 2: an unlabeled copy attached to a prompt.** No label matches, so the DLP scan of the prompt frame does the work. That frame can hold the attachment's metadata and extracted text, never its raw bytes. The transcript might also contain only the parts of the document that Claude reads as text. If the scanner finds regulated or classified material there, the server denies the prompt. It can't strip the passage and allow the rest, because rewriting and redaction are unsupported.

**Upload 3: a screenshot of page one.** Prompt frames exclude raw image bytes, so the prompt check doesn't inspect this image-only content.

**Upload 4: the report reaches Claude some other way.** One hook governs conversations across all Claude products in the organization, but file checks cover less: only some uploads on claude.ai. They don't cover every upload or every path by which content reaches Claude, so the label rule may never run on this copy.